SEP-2575, the Model Context Protocol (MCP) proposal created on 2025-06-18 under the title "Make MCP Stateless", gives a short definition of a truly stateless protocol. In such a protocol every request is self-contained and can be understood in isolation. The proposal calls this highly desirable and names three reasons for wanting it in MCP: inherent simplicity, scalability and reliability.